**Q: I set up Claude Desktop's Workforce Identity sign-in with Entra ID before and never touched ports. Now I'm doing Okta for another team. Is anything different?**

Okta needs a fixed port. In Claude Desktop on 3P (third-party inference) with Google Cloud's Agent Platform, formerly Vertex AI, the integer attribute `redirectPort` in `inferenceVertexWorkforceOidc` fixes the loopback port for the sign-in redirect. When it is unset, the app uses a free port each time.

Entra ID accepts any loopback port, so leave `redirectPort` unset there. For an identity provider that requires an exact port match, such as Okta, set it and register `http://127.0.0.1:<port>/callback` with that provider. If `redirectHost` is `localhost`, register `http://localhost:<port>/callback` instead.